The "haiku subagents + sonnet decide" configuration in the Claude Cookbook's cost optimization guide (August 9, 2026) has five Haiku subagents collect claim facts for one Sonnet decision call on the Claude API. In the guide's saved run it cost $0.0188 per task in the first trial and $0.0187 in the second, about $188 per 10,000 tasks and roughly 90% below the Opus baseline. Each trial of the ten-claim eval used 120 requests. Both trials scored 9/10: every escalation case passed, but the same routine claim, CLM-003, was wrongly denied each time.